**Does the application still owe Claude an edit?**

During a syntax repair with the Claude API text editor tool, one response from `claude-opus-5-6` asks for a `str_replace` (an exact text substitution) in `primes.py`, and the application has to perform it and report back. A later response holds nothing but Claude's written account of what was fixed. One field separates these cases: the pending request is marked `"tool_use"`, the final explanation is marked `"end_turn"`, and both values appear in `stop_reason`.